**Pull request: weekly digest of Claude Tag changes per channel**

This change adds a Python helper that sorts Claude Tag events from the Activity Feed under the Slack channel or workspace they concern. Event names call a channel or workspace an agent.

```python
AGENT_ID_FIELD = {
    "ccr_agent_created": "agent_id",
    "ccr_agent_updated": "agent_id",
    "ccr_agent_deleted": "agent_id",
    "ccr_agent_slack_binding_created": "agent_id",
    "ccr_agent_proxy_profile_bound": "scope_id",
    "ccr_agent_proxy_profile_unbound": "scope_id",
}

def agent_id_field(event_name):
    return AGENT_ID_FIELD.get(event_name)
```

**Why a lookup table.** Setting changes (`ccr_agent_updated`) and removals (`ccr_agent_deleted`) use `agent_id`, as creation does. Attaching a Claude Tag Bundle (`ccr_agent_proxy_profile_bound`) and detaching one (`ccr_agent_proxy_profile_unbound`) place the agent ID in `scope_id`.

**Display names.** Agent IDs start with `cagt_`, and no Claude Tag API response contains them. The digest resolves them from `ccr_agent_slack_binding_created`, which pairs `agent_id` with `slack_team_id` and `slack_channel_id`. An empty `slack_channel_id` marks a workspace. If the feed never recorded that event, the digest prints the raw agent ID.

**Removed channels.** Removing a channel detaches its Bundles without a separate event for each, so the digest clears every attachment on `ccr_agent_deleted`.

**Bundle edits.** `ccr_agent_proxy_profile_updated`, recorded when a Bundle's instructions, repositories, or plugins change, goes in a separate list keyed by `profile_id`. That field carries the Bundle's `id`, though some replaced-secret events lack it.

**Automation label.** Rows are tagged "API" when the actor is an `api_actor` with the `apikey_` ID of our Enterprise Admin API key, which is how events from the Claude Tag API identify their actor. That API is a beta (header `experimental-claude-tag-2026-10-21`) open to Claude Enterprise organizations only.